**Swapping the path patterns of a Claude Tag entry and nothing else (Python)**

To change an entry's paths while its ports, methods, and action stay put, send just the new patterns. Include every pattern you want to keep, because the list you send becomes the whole stored list.

```python
client = anthropic.Anthropic()

domain = client.beta.organization.claude_tag.bundles.domains.update(
    "apr_01Tk7mWb4XcQ9dF2yLs8Vn3e",
    bundle_id="capp_011CZkZjLP1cWxj5EtMmdgbq",
    match={"path_patterns": ["^/docs/"]},
)
```

This partial behavior is how the domain entry update, `POST /domains/{domain_id}` under the Bundle's URL, works in the Claude Tag API (beta, Claude Enterprise only). It accepts `match`, `action`, or both.